The `async_tools` setting on a scheduled deployment (an agent on a cron schedule) in Claude Managed Agents (beta header `managed-agents-2026-04-01`) gives each run's session async tools when it is `{type: "enabled"}`. A run that can't have them fails with `session_creation_rejected_error`, and the deployment is not paused by that failure. When runs keep failing for this reason, update the deployment with the setting below.

```json
{
  "async_tools": {"type": "disabled"}
}
```